`blockReadsOutsideWorkingDirectories` became stricter in Claude Desktop v6.28899.2 (2026-11-19). In Code sessions with this managed configuration key on, running in Auto or Bypass permissions mode, more shell commands ask first. A command that changes folder and then deletes everything there is refused with no prompt. An example of such a command:

```bash
cd build && rm -rf *
```